A site investigator learns on Tuesday morning that a participant was unexpectedly admitted to hospital overnight, and the records are still incomplete. He wonders whether to wait for the full story before telling anyone. Section 8.3.6 in Anthropic's clinical trial protocol skill says not to wait. The site reports a serious adverse event (SAE) to the sponsor's safety contact by phone call or email within 24 hours of becoming aware that the event meets SAE criteria, and hospitalization is one of those criteria. The initial report may be preliminary when full information is not yet available. The complete SAE report form follows within 24-48 hours. The site sends updates as new information arrives and submits a final report when the SAE resolves or stabilizes.